Pinning model versions is the recommended step whenever Claude Code on Amazon Bedrock is deployed to multiple users. A pin ties a model alias, a short name such as `sonnet` or `opus`, to a specific Amazon Bedrock model ID. When nothing is pinned, each alias resolves to the default that Claude Code has built in for Amazon Bedrock. That built-in default can trail the newest release, and your AWS account may not have it available yet.